# Worked example: fixing error C2259 in a Zoom authentication listener

Suppose a Windows developer writes `AuthServiceEventListener`, a class deriving from the Zoom Meeting SDK interface `IAuthServiceEvent`, and the build stops with this output, which the Zoom plugin's Windows Meeting SDK guide (in Anthropic's knowledge-work-plugins repository) uses as its example:

```
error C2259: 'AuthServiceEventListener': cannot instantiate abstract class
note: see declaration of 'AuthServiceEventListener'
note: due to following members:
'void IAuthServiceEvent::onNotificationServiceStatus(SDKNotificationServiceStatus,SDKNotificationServiceError)': 
  is abstract at auth_service_interface.h(256)
```

**Read the notes.** C2259 appears when a pure virtual method (one declared `= 0`) has no implementation. Here the notes supply three details: the name `onNotificationServiceStatus`, the two parameter types, and the location, `auth_service_interface.h` line 256.

**Check the whole interface.** Searching the header shows its pure virtual methods:

```bash
grep "= 0" SDK/x64/h/auth_service_interface.h
```

The pattern `SDK/x64/h/*.h` would cover all headers, and `SDK/x64/h/meeting_service_interface.h` would target the meeting interface instead. By the guide's count, `IAuthServiceEvent` requires 6 methods. Five are cross-platform: `onAuthenticationReturn`, `onLoginReturnWithReason`, `onLogout`, `onZoomIdentityExpired` and `onZoomAuthIdentityExpired`. The sixth, the one missing here, is Windows-only.

**Add the declaration.** `onNotificationServiceStatus` reports notification service status. It lives in an `#if defined(WIN32)` block, and a Windows build must implement it:

```cpp
#if defined(WIN32)
    void onNotificationServiceStatus(SDKNotificationServiceStatus status, SDKNotificationServiceError error) override;
#endif
```

The method also needs a body. The guide accepts an empty stub for a method whose functionality the app does not need.